**Q: My tunnel stack runs on a remote box but my browser is on my laptop. I can just copy the whole `data` folder over to register the CA, right?**

No, copy a single file. When you register the MCP tunnel's CA (certificate authority) in the Claude Console from a different machine than the one running the stack, only the certificate should leave the host. The mcp-tunnels plugin keeps it at `<deployment-dir>/data/ca.crt`, by default `~/mcp-tunnel/data/ca.crt`, and it is a PEM file of about 1 KB. The files `data/ca.key` and `data/tls.key` sit in that same folder and must never leave the host, so copying the entire directory would move exactly what has to stay.